Nine fields make up the example profile that Claude previews for a small business owner during onboarding. Business, Size and Top headaches describe the company and its problems. Connected tools lists what has been linked, such as QuickBooks and Gmail. Country, Currency and Financial year end follow, then Weekly cadence for check-ins and Onboarded for the date. This sample, filled with example data for a retail store called Lakewood Hardware, appears in gotchas.md, a reference file of the smb-onboard skill in Anthropic's Small Business plugin.